**Message Batches API: platform availability**

The Message Batches API, which sends many requests to Claude in one group, works on three platforms: the Claude API, Claude Platform on AWS, and Claude Models on Google Cloud (Anthropic managed). It isn't available on Amazon Bedrock, Microsoft Foundry, or Claude Models on Google Cloud (Google managed). Amazon Bedrock and Google Cloud each provide their own way to send requests as a batch.